A product director tried an agent on a handful of easy requests, got fluent replies every time, and still cannot tell whether her prompt is any good. Almost any wording seemed to pass.

She needs a case where the obvious move is wrong, and the Claude Agent SDK workshop (anthropics/agent-sdk-workshop, for the Python SDK) provides some. Several of its breakouts, the exercises in `02-breakouts/` where attendees assemble agents, include a deliberately tricky scenario that rewards careful prompting. They are T-1050 in customer-support, A-2201 in account-intelligence and the checkout incident in sre-agent.

The reasoning is that making an agent give an answer is trivial, while making it give the right answer when the obvious move is wrong is the interesting work. She can run her prompt against her breakout's tricky case, check the conclusion, revise the wording and run it again.